Why can't the parts-lookup agent open a supplier's site? In a farm equipment repair tool, the front agent calls a diagnostics agent, which calls a parts agent. Both the front agent and the parts agent permit `example.org`, yet fetches from it fail.

The agent in the middle is the one to inspect. In a Claude Managed Agents multiagent session (beta, header `managed-agents-2026-04-01`), an agent in the `predefined_agents` list of `subagents` is bound by three sets of `web_search` and `web_fetch` lists, all enforced at once:

1. Its own `allowed_domains` and `blocked_domains`.
2. Those of any agent that called it.
3. The current lists of the agent that the session runs.

If the diagnostics agent blocks `example.org`, or has an `allowed_domains` list that omits it, the parts agent cannot reach that host when diagnostics calls it. Such a `web_fetch` call returns the error code `url_not_allowed`.